**Q: `openssl version` on my old build machine prints 1.0.2. Good enough for the Claude MCP tunnels quickstart?**

It's too old. The quickstart for MCP tunnels, a research preview on Claude Platform, calls for OpenSSL 1.1.1 or later. OpenSSL comes preinstalled on macOS and most Linux distributions. Windows users install it separately and must make sure the `openssl` binary is on the `PATH`.

While you're checking that machine, confirm the other two requirements. It needs Docker and Docker Compose along with outbound internet access, and you need a role in the Claude Console that is allowed to manage MCP tunnels.